Maria is a backend developer who is blind and works through a screen reader all day. She wants to use Anthropic's coding tool in her terminal, but she wonders whether she will be able to follow what Claude is doing when the terminal layout stands between her and the text.

Claude Code has a screen reader mode for its command-line interface (CLI) that addresses this. The mode renders the interface as plain text, so a person using a screen reader can follow Claude's activity without a terminal layout in the way. It is opt-in, which means Maria has to turn it on herself. One way to do that is to start Claude Code with a flag:

```
claude --ax-screen-reader
```

An environment variable and a setting can enable the same mode.